**Q: What `name` should I give the browser tool? And do I list each browser action as its own tool?**

Give it no name, and list it once. In the beta Claude Messages API, the browser toolset is one entry in `tools[]` with `type: "browser_toolset_20260801"`, and that single entry declares the whole browser tool family. This differs from the bash and code execution entries, which carry the fixed names `"bash"` and `"code_execution"`. The browser entry has no `name` field.

```json
{"type": "browser_toolset_20260801"}
```

Its optional fields include `cache_control` and `configs`, and either may be null. Adjustments to individual members of the family, such as `hover` or `find`, go inside `configs` on this one entry.